Consistency within each model is not enough once a Claude API conversation crosses models. If model B runs the prefix check on thinking blocks that model A produced, verifying that the preceding conversation is unchanged, then a prompt or tool set that is constant for A and separately constant for B still breaks preserved thinking. For such a pair of models, the fix is to send identical `system` and `tools` values on both routes.